Participants in a workshop built on the AI Fluency for pK-12 Train the Trainer kit from Claude Academy warm up with a reflection, work through the core activities of the 4D Framework, use a delegation matrix, and finish by making a commitment. All four of these pieces are found in the learner workbook, which turns the session into work the learners carry out themselves.